**Default model change in Claude Desktop 3P: what happens to gateway aliases, projects, and Code folders?**

They stay as users set them. In Claude Desktop on third-party (3P) 20.12914.0 or later, a new first entry in `inferenceModels` replaces users' earlier model choices once, but it leaves these alone:

- A model with a name of your own, such as the gateway alias `claude-smart` or an application inference profile. A user who picked one keeps it.
- Projects, and folders in Code. New work there still starts on the model that the user last picked on the project's page or in the folder.
- The model that a user saved for new projects in **Settings**.